**How an MCP client signals that it wants refresh tokens**

Wanting refresh tokens is something a Model Context Protocol (MCP) client expresses in its own metadata, according to guidance that SEP-2207 added to the specification revision of 2026-07-28: its `grant_types` SHOULD contain `refresh_token`. Servers received a matching instruction about what to leave out. Neither their Protected Resource Metadata nor the scope in `WWW-Authenticate` is to carry `offline_access` (SHOULD NOT).